A senior front-end engineer signs off on many important changes. She loses track of what is waiting for her and wants to see what each change does to the interface.

One Claude Code team engineer who reviews a lot of critical changes keeps a personal review queue, according to Kevin Martin's December 16, 2026 claude.com article. It is an artifact (anything Claude makes for you) that lists every change waiting for their review. It shows each change's before-and-after states, including small videos of the UX flows. Claude keeps it current with scheduled tasks (formerly routines, in research preview).

The queue counts as a living artifact, one that supports ongoing work and is kept up to date. In the team's comparison, that category applies when someone comes back on an ongoing basis, "even if only you."